**Q: I automate our workspace settings. How do I swap the S3 bucket behind Enterprise Frontier Safeguards through the Admin API rather than the Claude Console?**

For customer-owned storage in Enterprise Frontier Safeguards (EFS, in beta), the Admin API flow is:

1. When you create and connect the new bucket, register it and activate it.
2. For each workspace on the old bucket, send the attach request with the new bucket's ID.
3. If the workspace's `transcripts_storage` field names the old bucket, set it to the new bucket's ID in that same request.

That field's full path is `inference_data_privacy.transcripts_storage`. Don't detach the old bucket first, or new Sealed Safety Data can go to Anthropic-managed storage. On Claude Platform on AWS, check with your Anthropic account team before changing buckets.